LOAD-CLAIMS, the claims-loading procedure of the fraud-detection skill in anthropics/healthcare, is a one-time onboarding per payer. Claude writes an ingest that can be re-run, validates it, and hands back the path of a `.duckdb` file, which the detection sweep then reads. The guide draws the division of labor in one line: "The LLM does the mapping; detection stays deterministic."